**Blast Radius: side pane versus the band above the prompt**

Blast Radius, a Claude Code mod that holds risky shell commands, shows its report in a side pane when the terminal is about 144 columns wide or more. Narrower terminals get the report in the band above the prompt, which only one mod can use at a time. If another mod that draws there, such as Replay Theater or Token Weather, takes the band, the Proceed and Cancel buttons may not show, and the command is refused after 10 minutes. Its README advises using a wider terminal or turning the other mod off when relying on Blast Radius.